**Q: C#, Anthropic SDK. Got a response from Claude. How do I print its text?**

Loop over `message.Content`, the response's content blocks, and call `TryPickText` on each one. When it succeeds, the `out` variable gives you the text block, and its `Text` property holds the words:

```csharp
using Anthropic;
using Anthropic.Models.Messages;

var client = new AnthropicClient();

var message = await client.Messages.Create(new MessageCreateParams
{
    Model = Model.ClaudeOpus5_6,
    MaxTokens = 1000,
    Messages = [new UserMessageParam { Content = "Suggest a name for a bakery." }],
});

foreach (var block in message.Content)
{
    if (block.TryPickText(out var textBlock))
    {
        Console.WriteLine(textBlock.Text);
    }
}
```

Because the call sits in an `if`, blocks that aren't text never reach `Console.WriteLine`. In the Claude API quickstart, `TryPickText` does for C# what the `block.type == "text"` check does for Python.